**Decision guide: what to settle before turning on the egress gateway on Kubernetes**

The egress gateway, `cma-egress`, is the proxy that carries sandbox internet traffic in self-hosted Claude Managed Agents. Answer these questions before the install.

**Does the cluster need preparation?** On Azure Kubernetes Service, satisfy the AKS requirements for `gateway` mode. Where node-level DNS is in use, disable it on sandbox nodes, since a sandbox able to reach it fails its startup checks. Where your own network policies permit cluster DNS, exclude sandboxes from them.

**Does Prometheus scrape the server?** The server chart's upgrade adds a network policy over the servers' pods, and it closes the metrics port, 9464. To keep scraping, put the namespace that Prometheus runs in into `server.telemetry.prometheus.scraper.namespace` in `cma-server-values.yaml`.

**Do you restrict the API port, 8400?** The added policy lets in every source there. Network policies are additive, meaning one admitting policy is enough for a connection, so your restriction would stop having any effect. To preserve it, set:

```yaml
egressGateway:
  ownAPIPortPolicy: true
```

Your policies then have to admit three groups on 8400: your clients or load balancer; the sandboxes and dispatcher in namespace `cma`; and pods in namespace `cma-server` that carry the label `anthropic.com/role: environment`. This choice changes the Prometheus answer too: allow the scraper on 9464 in your own policies, and skip `scraper.namespace`.

**Does a tool such as Argo CD manage the deployment?** Suspend its automated sync first, because it can revert your edits and restart what you stopped. Resume only when everything is running again and the tool's source reflects what you deployed.